Native integration with Claude Code was one of three benefits announced for a Claude API tool released on April 8, 2026. The second was versioning API resources in YAML files, and the third was quicker interaction with the API itself. The tool was a client run from the command line, and Anthropic called it the `ant` CLI.